**Worked example: one part number, two customer programs**

The supplier-quote-request skill of the Claude for Manufacturing plugin points out that a single part number can carry different quality clauses (the requirements a supplier must meet to ship the part) depending on which customer's program it is built for. Its own example has two customers. The first flows down AS9100 plus a level-3 PPAP. The second takes the same part under ISO 9001 with a certificate of conformance.

These sets differ in substance. The skill's certification clause requires a current registration to the applicable standard, which is ISO 9001 for general work, AS9100 for aerospace and IATF 16949 for automotive. PPAP is the automotive production-part approval package, and its submission level changes the cost materially. Level 1 is a warrant. Level 3 is a full package: dimensional results, material and performance test results, process flow, PFMEA and control plan. Quoting the wrong level is, in the skill's words, "a real and unpleasant cost surprise", and one of the more common ones.

Suppose the two sets were merged into a union. Every unit would then be quoted at the most expensive requirements, the price would be wrong, and the plant would go on losing money quietly. Suppose instead that only the intersection were kept. The plant would source parts that cannot legally ship to the stricter customer, which the skill describes as a nonconformance manufactured on purpose.

Claude is therefore told not to merge the sets. It surfaces the variation between the two programs and lets the buyer decide.